Both data handling programs named for the Messages API, zero data retention and HIPAA readiness, show the API as eligible. The Messages API is the Claude Platform interface that developers use to prompt models directly at `/v1/messages`. The two statuses differ in one respect. Zero data retention is marked eligible with restrictions for Covered Models, a designated group of Claude models, while the HIPAA status is simply "Eligible" and has no such qualifier attached to it.